**Q: When I position something with the Zoom Layers API, what units do x, y, width and height take? Does a bare number mean the same as "px"?**

They do not mean the same thing. Position and size parameters in the Zoom Apps SDK Layers API use a type called `PixelValue`, which accepts three formats:

```typescript
type PixelValue = `${string}px` | `${string}%` | number;
```

A string such as `"100px"` is measured in CSS reference pixels. A string such as `"50%"` is a percentage of the container or view. A plain number such as `1280` is a count of raw physical pixels. The Layers API reference in the partner-built Zoom plugin for Claude states that all position and size parameters accept these three formats.